`issuer_id`, `target`, `workspace_id`, `oauth_scope`, and `token_lifetime_seconds` are the fields that accompany `name` and `match` in an example Claude Workload Identity Federation (WIF) rule for an AWS role. `issuer_id` references the federation issuer, and `target` maps the rule to a service account. The other three set the workspace, the `workspace:developer` scope, and a 600-second lifetime.

```json
{
  "name": "prod-inference",
  "issuer_id": "fdis_...",
  "match": {
    "subject_prefix": "arn:aws:iam::123456789012:role/inference-worker",
    "audience": "https://api.anthropic.com"
  },
  "target": { "type": "service_account", "service_account_id": "svac_..." },
  "workspace_id": "wrkspc_...",
  "oauth_scope": "workspace:developer",
  "token_lifetime_seconds": 600
}
```